**Claude API: supported locations**

The Claude API is supported for use in a number of locations. Anthropic, the company behind Claude, publishes updates about where the Claude API is supported on its website, and it asks people to check there in the future for changes. A developer who wants to know whether the Claude API is supported in a particular location should therefore look at Anthropic's website for the current information.